**What do I actually ask the app's owner at grading sign-off?** First time building an eval for someone else's Claude app, and "looks good?" feels too weak.

Show them the graded pilot cases, for example five, have them open each one, and then ask three things:

1. Would you have scored any of these differently?
2. Is there something you care about that this isn't measuring?
3. Is it penalizing something you don't actually mind?

The first question checks whether the grades match the owner's own judgment. The second looks for a missing criterion, and the third for a criterion that shouldn't be there. Ask only after they have read the outputs alongside the grades, since they can't approve grading whose raw material they haven't seen.